**Tailoring Claude to sales, legal, or financial analysis**

Sales, legal, and financial analysis are the job functions Anthropic cites when explaining how Claude can be shaped to a specific line of work. The tool it recommends for that shaping is the plugin in Cowork, its product where Claude delivers finished work toward a user's goal. A plugin groups skills, connectors, slash commands, and sub-agents, and Anthropic says that while any use case is possible, fitting Claude to a job function is where plugins are especially powerful.